Priya, a product manager at a meal-delivery company, wrote a four-page spec for a "pause my subscription" feature. In the planning meeting, half the room pictured a toggle and the other half pictured a calendar, and nobody could say whether the idea was good.

Claude Design fits this problem, because a feature idea is easier to judge when people can click through it. Priya describes the pause feature in a conversation, and Claude builds a prototype that her team can open and try.

How closely the result resembles her app depends on one condition. If Claude has the company's design system (its colors, type and components, kept in one place in Claude), it builds the prototype from the product's own components, such as its real buttons and forms.